# How to set up gopls for the gopls-lsp plugin in Claude Code

The gopls-lsp plugin gives Claude Code a Go language server that provides code intelligence, refactoring, and analysis. It is kept in the `plugins/gopls-lsp` folder of Anthropic's `claude-plugins-official` repository on GitHub. The steps below prepare gopls, the language server program that the plugin's README tells users to install.

**Step 1: Confirm that the project's files match.** The plugin lists one supported file extension, `.go`. Check that the code you want to work on is in files with that extension.

**Step 2: Install gopls with the Go toolchain.** The plugin's README gives a single command for this:

```bash
go install golang.org/x/tools/gopls@latest
```

**Step 3: Check your PATH.** PATH is the environment variable listing the directories where programs are looked up by name. The README says to make sure that `$GOPATH/bin` is in it, and it names `$HOME/go/bin` as the alternative directory.

**Step 4: Read further if needed.** For details about gopls itself, the plugin points to two places. The gopls documentation is at https://pkg.go.dev/golang.org/x/tools/gopls, and the gopls code is in the GitHub repository at https://github.com/golang/tools/tree/master/gopls.

The `claude-plugins-official` repository also carries a general warning that applies before installing, updating, or using any plugin: make sure you trust it. Anthropic states that it does not control what MCP servers, files, or other software are included in plugins, and that it cannot verify that they will work as intended or that they won't change.